**Q: Archiving a vault on the Claude API: where does the vault's identifier go?**

It goes in the URL. The beta Archive a Vault endpoint, `POST /v1/vaults/{vault_id}/archive`, has exactly one path parameter, `vault_id`. That value is a string, and it is the unique identifier of the vault you want to archive. (A vault is the Claude API object that stores credentials for agents to use during sessions.)

Substitute the identifier between `/v1/vaults/` and `/archive`. With the sample ID `vlt_011CZkZDLs7fYzm1hXNPeRjv`, the request line reads:

```
POST /v1/vaults/vlt_011CZkZDLs7fYzm1hXNPeRjv/archive
```

In a shell script, a variable such as `$VAULT_ID` fills that position: `https://api.anthropic.com/v1/vaults/$VAULT_ID/archive`.